**How many extra packages does it take just to print Claude spans?**

*I want a quick local look at what the Anthropic SDK emits, with no monitoring backend. I expect a long dependency list.*

In Python, Ruby, PHP and C#, it takes one package beyond the Anthropic SDK:

```bash
# Python
pip install opentelemetry-sdk

# Ruby
bundle add opentelemetry-sdk

# PHP
composer require open-telemetry/sdk

# C#
dotnet add package OpenTelemetry.Exporter.Console
```

Each command gives an application that doesn't use the OpenTelemetry SDK yet that SDK with a console exporter, which prints spans. Python and Ruby share the name `opentelemetry-sdk`, whereas PHP spells it `open-telemetry/sdk` with a hyphen in the vendor part. After installing, register a tracer provider that uses the console exporter before the first call that you want to trace.